**Scaling every cost by one factor**

Yusuf, a procurement manager, wants all metered spend on his company's Claude apps gateway scaled by the same factor. His workaround has been adjusting each cap by hand in a spreadsheet.

The `pricing.multiplier` setting does this inside the gateway. The usage meter, which tallies costs against spend limits, first picks a rate for each request: a `pricing.overrides` row, a list price, or the unknown-model tier. Whichever rate applies, the meter then multiplies the amount by `pricing.multiplier`. The default is `1`, which leaves amounts unchanged.

Because it applies after rate selection, the multiplier also scales amounts priced by an override row. It requires a gateway server running Claude Code v2.1.227 or later. The results remain USD estimates, so Yusuf should still reconcile billing against the provider's usage reporting.